**The common methods of the Zoom Apps SDK**

The Zoom Apps SDK (`@zoom/appssdk`) gives JavaScript APIs to web apps that run in the embedded browser of the Zoom client. The zoom-apps-sdk skill, part of the partner-built Zoom plugin for Claude in the anthropics/knowledge-work-plugins repository, lists the methods used most often. They can be sorted by purpose.

Setup comes first. `config()` initializes the SDK and requests capabilities, meaning the APIs that the app will use. `authorize()` triggers In-Client OAuth, an authorization flow that needs no browser redirect.

A second group reads the app's surroundings. `getMeetingContext()` returns the meeting ID, topic and status. `getUserContext()` returns the user's name, role and participant ID. `getRunningContext()` returns the current running context, which identifies the Zoom surface where the app is running, such as `inMeeting` or `inMainClient`. `getMeetingParticipants()` lists participants.

Three methods reach outward from the app. `shareApp()` shares the app screen with participants, `sendAppInvitation()` invites users to open the app, and `openUrl({ url })` opens a URL in an external browser.

Communication between copies of an app takes two calls. `connect()` connects to other app instances, and `postMessage()` sends a message to the instances that are connected.

The remaining methods control what appears on screen. `runRenderingContext()` starts the Layers API in either immersive mode, which builds custom video layouts, or camera mode, which draws virtual camera overlays. `expandApp({ action })` expands or collapses the app panel, and `showNotification()` shows a notification in Zoom.